**Q: I've seen people mention a "keep-alive" for prompt caching on the Claude API. What does that request actually look like, and how often do you send it?**

It is an extra request that carries the same unchanged prefix as your cached prompt and sets `max_tokens: 0`. Its purpose is to keep the 5-minute prompt cache warm while the conversation is idle. Send one every 4 minutes, and count those 4 minutes from the moment the previous request started.

Anthropic tested this pattern on Claude Fable 5.1 on August 26, 2026. Every keep-alive request that was answered refreshed the cache, and its response reported no output tokens. That result covers answered requests only: in the same day's tests with 45-minute pauses, some keep-alive requests were refused by rate limits.